**Q: I've got an existing JSON Schema with a comment tree that references itself, a 1-to-5 rating and a cap on title length. Will Claude's structured outputs enforce all of that?**

None of those three is supported. Structured outputs in the Claude API hold output to a JSON schema, but they leave out:

- recursive schemas, such as your self-referencing comment tree
- the numerical constraints `minimum`, `maximum` and `multipleOf`
- the string constraints `minLength` and `maxLength`
- complex array constraints

For the rating, you could list the allowed values with `enum`, which is supported. If you define the schema as a Pydantic model or Zod schema, the Python and TypeScript SDKs remove unsupported constraints and validate them client-side. A raw schema in `output_config` gets no such handling.